Tracing how one file in a Claude Managed Agents memory store evolved takes a short loop in Python. Memory stores are in public beta, and they keep a snapshot, called a memory version, for every mutation. Pass the store's ID positionally, restrict the query to the file with `memory_id`, and collect each snapshot's ID and kind of change. The SDK method doing the work is `memory_versions.list`, whose items come newest-first:

```python
history = []
for v in client.beta.memory_stores.memory_versions.list(store.id, memory_id=mem.id):
    history.append((v.id, v.operation))
```